Two character checks in Update Bundle guard a Claude Tag Bundle's `instructions`. One returns `400` for non-empty text with no visible character, such as only white space. The other returns `400` for hidden characters, such as control characters, directional formatting characters, or runs of invisible characters. Tabs, line feeds, and carriage returns aren't considered hidden. The API skips both checks when the submitted text is identical to the stored instructions. Update Bundle belongs to the Claude Tag API (beta, Claude Enterprise organizations only).